**Doesn't a pending confirmation on a `bash` call lock the shell until I decide? I've assumed so in my Claude Managed Agents approval flow.**

That assumption fails once async tools are enabled. In Claude Managed Agents (beta), async tools keep the agent working while tool calls are open, and a call that waits on you doesn't stop the agent's other work. For a `bash` call whose `evaluated_permission` is `ask`, the shell's state can change between the moment the call's event arrives and the moment you send your `user.tool_confirmation` event.

An approval holds back one call only. A client that confirms `bash` calls has to expect that the shell it approves against may differ from the shell as it was when the call was made.